On a Saturday night a trial participant develops a mild headache and is unsure whom to tell. Under the adverse event (AE) reporting rules that Anthropic's clinical trial protocol skill writes into Section 8.3.5, participants are instructed to report new symptoms, health problems or changes in health immediately, and they carry a wallet card with a 24/7 contact number. Once the site becomes aware, it has 24 hours to document the AE in two places: the participant's medical record, which serves as source documentation, and the electronic Case Report Form (eCRF). Every AE is recorded, minor or not. If the headache is non-serious, it reaches the sponsor through scheduled data transmission, typically weekly or monthly, and the sponsor monitors the AE data for trends and signals.